**User profiles in the end-customer ZDR process**

User profiles are required for every end customer (a customer of your Claude Platform product) that you mark as eligible for zero data retention (ZDR). Marking is the last of three activities. You begin by checking end customers against Anthropic's criteria, which apply on certain models. Next you separate eligible traffic from other traffic. Once the profiles have been created, you mark the end customers who turned out to be eligible.